An accounting assistant helps small shops reconcile their books. After the heavy matching work is done, users ask simple follow-ups, and the developer wants to dial Claude down for those without starting a new chat.

The Claude API handles this with per-message effort, a beta feature on select models such as Claude Sonnet 5.6. It sets a new effort level for later turns and takes three steps. First, add a message with `role: "system"` to `messages`, give it empty `content`, and put the new level in `output_config.effort`:

```python
{"role": "system", "content": [], "output_config": {"effort": "low"}}
```

Second, send the beta header `mid-conversation-output-config-2026-07-01`. Third, do not touch the effort value at the top level of the request. Leaving that value alone is what lets the cached prefix of the conversation keep matching.